A restaurant chain wants Claude's ordering-system token sent on only twelve specific URL paths. The developer lists all twelve when creating the entry, and the call fails with a `400` and no error code.

The Claude Tag API (beta, Claude Enterprise organizations only) sets these limits on a Bundle credential's name, hosts and paths:

| Field | Limit |
| --- | --- |
| `display_name` | 255 characters |
| `allowed_hosts` | 1–100 entries |
| `path_prefixes` | 8 entries of up to 128 bytes each |

Twelve entries in `path_prefixes` is four too many. Because each entry matches by prefix, related paths can share one: `/v1/data/` matches the paths under `/v1/data/`, though not `/v1/data` itself. The developer can merge the list down to eight or fewer, and should also limit the secret at the ordering service, since prefixes don't replace its permissions.